**My agent's build step runs in the sandbox and has to write to a cache folder. How do I permit that in the TypeScript Agent SDK?**

Add the folder to `allowWrite`. That property belongs to `SandboxFilesystemConfig`, the object under `sandbox.filesystem`, and it lists the file path patterns that get write access in sandbox mode. Its default is an empty array, `[]`.

```typescript
import { query } from "@anthropic-ai/claude-agent-sdk";

for await (const message of query({
  prompt: "Build my project",
  options: {
    sandbox: {
      enabled: true,
      filesystem: { allowWrite: ["/tmp/build-cache"] }
    }
  }
})) {
  if ("result" in message) console.log(message.result);
}
```

The path shown is only an example, so substitute your own. The opposite setting is `denyWrite`, which lists patterns that are refused write access.